**How long, and by whom, an MCP tool list can be reused**

A server can tell clients that its tool list may be cached for five minutes. In the Model Context Protocol (MCP, version 2026-07-28) it does so by putting `300000` in `ttlMs`, a hint about freshness whose unit is milliseconds, not seconds. The separate question of who is allowed to reuse the response is answered by `cacheScope`, for example `"public"`. Both fields sit in the `tools/list` result next to `"resultType": "complete"`. For the complete behavior, implementers follow the MCP specification's caching utility.